A wedding caterer notices that her replies to new inquiries open with a paragraph about her company's history. A couple asked whether she can serve 120 guests outdoors, and the answer sits in the fourth paragraph.

Anthropic's Small Business plugin includes a skill called speed-to-lead, which has Claude draft replies to inbound leads. One rule is shared by all of its reply types: "answer the actual question first." The skill's reasoning is that everything else in the reply is secondary to proving that a real person read what the prospect wrote.

Its worked example shows the order. A prospect asks whether the business handles a multi-building portfolio, and the line after the greeting begins, "Yes — we cover multi-building portfolios on a single service plan." For the caterer, the outdoor question would be answered right after the greeting.